**Keeping research replies conversational**

A reply shown in a chat bubble is meant to sound like a colleague sending a text, not like a generated report. That goal shapes the Chat SDK × Claude Managed Agents quickstart, a research analyst in a browser chat window. Its page renders markdown, so headings, tables and code fences would cause no breakage there. They are banned anyway, for tone, and the ban is written into the analyst's system prompt.